**Q: Just created a Claude Console organization. Do I have to make a workspace before anything else, and why would I want more than one?**

One already exists, because every Claude Console organization has a default workspace. A workspace is a part of the organization where requests to Claude run.

Adding more is optional. It helps when you want to separate work, for example with one workspace for each team or one for each environment. A workspace that you add can have its own members, and it can have its own spend limits and rate limits. If a search team and a support team share your organization, giving each its own workspace lets you choose who belongs to each one and set different limits for them.